Catching up on an agent's earlier turns, watching its next ones live and stepping in when needed can all happen in one terminal. The Claude Managed Agents session has to exist beforehand, and whether you may act on it depends on its state: once it is `terminated` or has been archived, it can be read but accepts no intervention. The `ant` CLI from Anthropic provides this through `ant beta:sessions connect <session-id>`.